**Stuck on the first draft**

Priya, a junior developer, has spent an afternoon drafting a long prompt for an AWS coding helper built on Claude. It has many rules and special cases, and she has not run it once because it never feels finished.

The Claude Academy course "Claude with Amazon Bedrock" takes a lighter route when developing a prompt for evaluation: begin with a simple first version, which keeps things manageable. Its "Prompt v1" is a single Python f-string:

```python
prompt = f"Please provide a solution to the following task: {task}"
```

Here `task` is the user's task description. The course's goal is stricter than this line, since responses should contain only Python code, JSON configuration, or a regular expression with no explanations. Priya can still start from this one sentence, combine it with test cases, and see how it performs.